Attached skills and repository skills are the two delivery methods for skills in Claude Managed Agents (beta), and one session can use both. Attached skills are listed in the agent's `skills` array (`Skills` in C# and Go) and are either pre-built Anthropic skills or custom skills uploaded to the workspace. Repository skills are discovered at session start in the root `.claude/skills` directory of a GitHub repository mounted in a cloud sandbox. On Amazon Bedrock, agents instead get skills from folders, without the Skills API or a GitHub repository.